**Q: I came across something called Plus AI MCP while browsing Claude plugins. What is it?**

Plus AI MCP is a plugin listed on the Claude marketplace. It connects Claude to Plus AI so that you can create and edit professional PowerPoint presentations without leaving Claude. The listing describes Plus AI itself as "an AI agent and set of tools for professional presentation makers." In practice, you ask Claude for a new deck or for changes to an existing one, and the work is done through Plus AI's tools. You need to connect a Plus AI account first, and creating or editing presentations requires eligible account access and uses your Plus AI credits.